**Q: Sample prompts for DCF or LBO work in Claude's Financial Analysis plugin?**

The plugin's listing in the Claude marketplace gives one for each. Under the label DCF Model, meaning a discounted cash flow model, the example is:

"Build a discounted cash flow model for Tesla with a 5-year projection"

Under LBO Model, meaning a leveraged buyout model, the example is:

"Structure an LBO for a $2B enterprise software company at 6x EBITDA"

Both are single plain-language sentences. The DCF prompt names a specific company, Tesla, and sets the projection length at five years. The LBO prompt names no company and instead describes the target by size and sector, along with a 6x EBITDA multiple.